**When does anyone actually read request bodies by hand?** *I've built plenty of integrations and rarely look at payloads. Does Claude tool calling give me a reason?*

There are two occasions. One is calling the Claude Messages API without an SDK, where the JSON is what you write and parse. The other is debugging, when you need to know what your own code really sends. Tool calls make this useful because one answer spans two requests, and your code builds the second from the first response. When reading that second body, check that the original request is repeated, that the `assistant` message includes the `thinking` block even if its text is empty, and that the `tool_result` sits in a `user` message with a `tool_use_id` equal to the call's `id`.